Whether another page of Workspaces remains to be fetched is reported as a boolean in every successful reply from the Claude API's List Workspaces endpoint, `GET /v1/organizations/workspaces`. The value refers to the direction in which the caller is paging, and the field is called `has_more`. Beside it sit the Workspace objects themselves, in the `data` array, and the two boundary IDs, `first_id` and `last_id`.